Archive Federation Rule is the Claude API endpoint that archives one of an organization's federation rules. It is a **POST** request to the rule's own path with `/archive` added at the end:

```
POST /v1/organizations/federation_rules/{federation_rule_id}/archive
```

The `{federation_rule_id}` segment names the rule being archived. The endpoint requires an OAuth access token with the `org:admin` scope and does not accept Admin API keys.